To make a rule like `Read(./.env)` hold in Claude Desktop's Code tab through the Claude apps gateway, plan for three things: setting up users' machines beforehand, adding a `desktop` key to the policy, and losing web search in Claude Desktop. An empty `desktop` value is enough:

```yaml
managed:
  policies:
    - match: {}
      code:
        permissions: { deny: ["Read(./.env)"] }
      desktop: {}
```

The rule itself goes under `code`, the settings key supported from Claude Code v2.1.296 on the gateway server.